# Code review: a bash script that rolls a Plugin out to several RBAC Groups

The script under review calls the Set Plugin Installation Setting endpoint of the Claude Plugins API, which is open only to Claude Enterprise organizations (not Claude Console organizations, nor those with HIPAA readiness enabled). It gives one organization-owned Plugin the setting `available` for each RBAC Group ID in `GROUP_IDS`.

```bash
for TARGET in $GROUP_IDS; do
  curl https://api.anthropic.com/v1/organizations/plugins/$PLUGIN_ID/installation_settings/$TARGET \
      -H 'Content-Type: application/json' \
      -H 'anthropic-version: 2026-10-21' \
      -H "Authorization: Bearer $ANTHROPIC_API_KEY" \
      -d '{"installation_preference": "available"}' &
done
wait
```

**Blocking: remove the trailing `&`.** It launches every request in the background at once. The targets differ, but the Plugin is the same, and simultaneous writes for one Plugin are handled in turn by the server, which can reply `503` to some of them and leave those unapplied. Writes for a given Plugin should go out one at a time.

**Blocking: handle the retryable 503.** The script never inspects a response. The `503` caused by simultaneous writes carries `x-should-retry: true`, and that write is safe to repeat after a wait of a second or two. Add that check and a short `sleep` before resending.

**Needs pacing.** The limit is 60 requests per minute per organization, and all Plugins API requests that create, change, or delete something draw on that same allowance. A long `GROUP_IDS` list in a fast loop can exceed it, and any other tool in the organization that modifies Plugins uses the same allowance.

**Fine as it is: reruns.** When a target already holds `available` as its own value, writing `available` again changes nothing. Groups finished in an interrupted run keep their setting untouched when the script starts over.